**Q: My laptop has an active Anthropic profile, and a CI script I run locally sets federation variables. Which one does the SDK use?**

The federation variables, provided nothing higher is set. The Anthropic SDK for the Claude API walks five credential sources and stops at the first that yields a credential:

1. A constructor argument: API key, access token or credentials.
2. `ANTHROPIC_API_KEY` or `ANTHROPIC_AUTH_TOKEN`.
3. `ANTHROPIC_PROFILE`.
4. The Workload Identity Federation variables: `ANTHROPIC_FEDERATION_RULE_ID`, `ANTHROPIC_ORGANIZATION_ID`, and `ANTHROPIC_IDENTITY_TOKEN` or `ANTHROPIC_IDENTITY_TOKEN_FILE`.
5. The active profile from `<config_dir>/active_config`, falling back to a profile called `default`.

Profiles show up twice. One named in `ANTHROPIC_PROFILE` beats federation variables, whereas the one recorded in `active_config` loses to them.